A vault holds per-user credentials for third-party services on behalf of Claude Managed Agents sessions. You register the credentials a single time, and afterward you point to them by ID when creating a session. Workload authorization grants, listed as a feature under vaults, address another case. These are signed, short-lived grants with which an agent calls an OAuth-protected MCP server as itself, and they leave you with no secret to store.